**How to fill a code map with a real codebase**

The code map template (`code-map.md`) belongs to the playground skill of the Playground plugin in Anthropic's claude-plugins-official repository. It is meant for playgrounds that show codebase architecture, such as component relationships, data flow and layer diagrams, and that collect feedback through comments. These steps pre-populate one for a specific project.

1. Choose 15-25 key components and record their real file paths. Each becomes a node.
2. Sort the components into logical layers such as UI, API, Business Logic, Data and External.
3. Give each layer a horizontal band of Y positions, spaced consistently. The template's example puts Client at y 30-80 and Server at y 130-180.
4. Write each node as an object with `id`, `label`, `subtitle` (the file path), `x`, `y`, `w`, `h`, `layer` and `color`.
5. Add 20-40 connections based on actual imports or calls, each with `from`, `to`, `type` and an optional `label`.
6. Define presets such as "Full System", "Frontend Only", "Backend Only" and "Data Flow".
7. Wire up filtering, so that nodes are toggled by layer and connections by type.

```javascript
const nodes = [
  { id: 'api-client', label: 'API Client', subtitle: 'src/api/client.ts',
    x: 100, y: 50, w: 140, h: 45, layer: 'client', color: '#dbeafe' },
];

function renderDiagram() {
  const visibleNodes = nodes.filter(n => state.layers[n.layer]);
  // Draw connections first (under nodes), then nodes
  connections.forEach(c => drawConnection(c));
  visibleNodes.forEach(n => drawNode(n));
}
```

The sample node's `y` of 50 places it in the Client band. Connections are drawn before nodes so that the lines sit underneath them.